The shared medication dosing block, one of Anthropic's `<medical_guidance>` system prompt snippets for children's medicine questions, serves nine models: Claude Fable 5.1, Claude Fable 5, Claude Opus 5.5, Claude Opus 5, Claude Opus 4.8, Claude Opus 4.7, Claude Opus 4.6, Claude Sonnet 5.5 and Claude Sonnet 5. Other models are not covered by it. Claude Sonnet 5.6 has separate text, as do Claude Haiku 5.5, Claude Sonnet 4.6 and Claude Haiku 4.5, and those four texts are distinct from one another.